Leila used to start long coding jobs from her browser before leaving the office. After her employer, a hospital group on Claude Enterprise, applied the HIPAA configuration, that option stopped working, and so did `claude --cloud`.

This is expected. The HIPAA configuration brings sessions on a member's own computer under Anthropic's Business Associate Agreement, and while it is applied these cloud features are not available:

- Claude Code cloud sessions, whether started from Claude Code on the web, Claude Desktop or `claude --cloud`
- Claude Code in the Claude mobile app
- Cowork in the cloud, started on the web or in the Claude mobile app
- Scheduled tasks that run in the cloud
- Self-hosted environments, which run cloud sessions on the organization's own infrastructure

No setting turns them on. Leila can run her jobs locally, in the terminal or in the Code tab of Claude Desktop once an Owner enables it.